**Q: Am I right that under the Brand Voice plugin a piece of content doesn't have to show every brand attribute? And what does the check involve?**

You're right. The brand-voice-enforcement skill in Tribe AI's Brand Voice plugin for Claude Cowork says not every attribute needs to appear in every piece, and that the 2-3 most relevant to the content type and audience take priority. The check uses the brand's "We Are / We Are Not" table of traits and boundaries. For every piece of content, the skill tells Claude to:

1. Check whether the content reflects each "We Are" attribute.
2. Check whether it avoids crossing each "We Are Not" boundary.
3. Revise the specific passage if a boundary is crossed.
4. Find a natural place to express an attribute that is missing.